For a coding workshop, an instructor wants students' Claude Code sessions to work only from the exercise files, with no web pages fetched and no sandboxed command reaching outside hosts. He tried `"deny": ["WebFetch"]` and noticed that sandboxed commands could still reach the same hosts as before.

That bare rule, the tool name with no `domain:` part, makes Claude Code remove the `WebFetch` tool. It has no effect on which hosts sandboxed commands can reach. The domain form does what he wants:

```json
{
  "permissions": {
    "deny": ["WebFetch(domain:*)"]
  }
}
```

With `WebFetch(domain:*)` in `deny`, Claude Code keeps the tool but refuses each fetch, and sandboxed commands can't reach any host. Because the rule uses a wildcard, it needs Claude Code v2.1.172 or later to match fetches.